# Troubleshooting: "Tool input schema is invalid" in Claude Code

**Symptom.** Claude Code shows one of these errors, and the whole request fails:

```text
API Error: 400 ... tools.N.custom.input_schema: JSON schema is invalid
API Error: 400 ... tools.N.custom.input_schema.properties: Property keys should match pattern '^[a-zA-Z0-9_.-]{1,64}$'
```

**Meaning.** Each tool sent to the API declares an `input_schema`, the JSON Schema that describes its parameters. The first message says that one schema isn't valid JSON Schema draft 2020-12. The second says that a top-level property name breaks the quoted pattern. `N` is the tool's position in the request's tool list, so it gives you no name to look up.

**Why it is unusual.** When Claude Code loads the tools of an MCP (Model Context Protocol) server, it drops those whose schema would fail this validation, so requests normally contain none. One can still get through, for example when feature flag fetching is on but the flags haven't arrived, or when the schema's `$schema` declares a dialect other than draft 2020-12. Before v2.1.328, it could also happen with fetching off.

**Fix.**

1. On a version earlier than v2.1.300, run `claude update` in your shell. Those versions didn't retry without the rejected tool's parameters, so the error came back on every request that included the tool.
2. Remove or disable the MCP server that declares the schema. On v2.1.216 or later, look through each server's log for a line naming a tool whose input schema would be rejected. When no log names one, disable servers one at a time.
3. If the server is yours, make the schema valid JSON Schema, and keep top-level property names between 1 and 64 characters, using only ASCII letters, digits, `_`, `.` and `-`.